You suspect one Claude call is slow and attach a timer to that call alone, while the client already logs everything. The timer ends up on the inside: the logger's outbound code runs, then the timer's, and the response passes the timer before it reaches the logger. Anthropic SDKs produce this order by putting middleware added for one request after the client's middleware, and earlier middleware wraps later middleware. The C# SDK is the exception, because there you supply a whole new list of handlers for the request and that list sets the order.